**Matching a firm's standards for documents that leave the office**

Work headed to a court or to a client has to meet the level of formality that audience expects. A law firm's template documents already show what that looks like, so supplying them is one way to communicate it. Stating the required formality directly in the prompt is the other. Either approach is recommended when Claude is preparing such a document.